When an application needs live audio, video and transcripts from Zoom over a WebSocket, the partner-built Zoom plugin for Claude points to `zoom-rtms` together with `zoom-webhooks`. This pairing is recorded in the plugin's `zoom-general` skill, in the anthropics/knowledge-work-plugins repository, under the use case Real-Time Media Streams. Its row in the skill's table links to `use-cases/real-time-media-streams.md`.